Knowing which spreadsheet a total came from, or which email a recap was based on, lets you trace a result back to its origin. The Claude Duet research preview, available on Pro, Max, and Ultra plans through a waitlist, provides that trail. Each number or summary from Claude Duet is accompanied by a statement of the email, file, or spreadsheet it was drawn from.